**Finding out when an organization setting changed**

Priya runs IT for an architecture firm and keeps a spreadsheet of every admin toggle her team flips for Claude's desktop app. The spreadsheet is always behind, and nobody can say what a switch was set to last month.

The Compliance API activity feed can replace it. A call to `GET /v1/compliance/activities` lists the organization's activities, and changes to Claude Desktop and computer use settings arrive inside a `ClaudeOrganizationSettingsUpdated` activity. That activity has an `updates` array. Each entry carries a `type` naming the setting, a `current_value` and a `previous_value`:

```json
{
  "type": "claude_desktop_workspace_folders_disabled",
  "current_value": true,
  "previous_value": false
}
```

Priya's script should loop over `updates` and branch on `type`. A page of results can hold fewer than `limit` activities while `has_more` is `true`, so the script keeps paging until `has_more` is `false`.